**True or false: five claims about the Compliance API Activity Feed**

**"Any key that reads the feed can also delete the chat behind an entry."** False. The feed at `GET /v1/compliance/activities` accepts Compliance Access Keys and Admin API keys that carry `read:compliance_activities`. Querying or deleting the chats, files, and projects behind its entries takes a Compliance Access Key.

**"The feed exposes sensitivity labels on uploads."** True. For files that members upload to a chat or a project, it shows the Microsoft Purview sensitivity labels, known as MIP labels.

**"Filtering by `organization_ids[]` makes a parent organization key return a linked organization's copies."** False. A copy is the extra record that the feed writes for each linked organization an activity applies to. A parent key never returns one, whatever the filter. Leaving the filter out is how that key reads the originals.

**"Every setting change is copied to linked organizations."** False. Copies exist for exactly four setting types: `org_sso_toggled`, `org_domain_sso_enforcement_updated`, `org_connector_domain_guard_updated`, and `org_compliance_api_settings_updated`. Each reaches all organizations that the setting applies to. When the change came from one organization's settings page, that organization keeps the original activity and gets no copy.

**"A member who uses a `gmail.com` address can be brought into account-level recording."** False. Account-level activities, which belong to a member's account and not to one organization, are recorded only for verified email domains. A domain such as `gmail.com` is one that the organization cannot verify, so the feed does not record these activities for that member.